**The pilot run as a cost basis for a Claude eval**

A pilot is a small run of an eval, carried out before the full run against a Claude application. It supplies the basis for the eval's cost estimate in three steps: run the pilot, read `usage` from it, then multiply up to the size of the full eval. The numbers being multiplied should come from the pilot itself. A survey of the application's historical logs is not the basis to use.